**Does the issuer URL I register with Anthropic for Microsoft Entra ID just need to point at the right tenant, or does the exact string matter?**

The exact string matters. In Workload Identity Federation for the Claude API, the federation issuer is the record that tells Anthropic which token issuer to trust, and its `issuer_url` has to be identical to the `iss` claim in the Entra token. A v2.0 Entra token carries this issuer:

```
https://login.microsoftonline.com/<TENANT_ID>/v2.0
```

Register that value, including the `/v2.0` ending, if your tokens are v2.0. To find out which version you have, decode a token and read its `ver` claim, which is `1.0` or `2.0`. If it says `1.0`, the v2.0 URL above is not the setup for your tokens. An issuer mismatch is a common cause of the opaque `401` `Authentication failed` response.